The replacement containers for a property manager's maintenance-request assistant started cleanly, but the developer wants evidence that they handle real work before he shuts the old ones down.

He runs a Claude Enterprise MCP tunnel on one Docker Compose host and is using the no-gap method, where a second Compose project, named in the shell variable `NEW`, runs beside the first. The fourth step tests that project. He makes tool calls from Claude and reads the new proxy's log:

```bash
docker compose -p "${NEW:?}" logs mcp-proxy
```

He keeps calling until the log shows `request completed` with status `200` or `202`. One call may not be enough, because either project can take a call once the new tunnel client has connected. The step has a second condition: he continues only if no call fails. With both met, he moves on to stopping the first project.